# Worked example: one stoppage, one row in the report

Suppose a machine stops during a shift and a supervisor asks Claude to "put it in the report now," before any technician has tested a cause. The skill handling this is `breakdown-to-next-report`, Chain 4 of the Claude for Manufacturing plugin in the anthropics/claude-plugins-official repository. It chains `breakdown-diagnosis` into `daily-production-report`, so the diagnosis and its downtime reach the next morning's downtime log and exceptions.

Two records can describe this stoppage: the diagnosis record, and the downtime row from the MES (manufacturing execution system). The chain matches them on asset plus start time, which means the same `asset_id` and a `started_at` within the same shift.

**If an MES row matches,** the report carries a single row for the stoppage, and the diagnosis fields are attached to it. The output must contain two lines:

```
Matched the diagnosis record to MES row <asset, started_at> on asset plus start time
counted once.
```

The skill explains why both are required: flagging a possible double count without stating the rule leaves the reader to reconcile it.

**If no MES row matches,** the output says so, and the diagnosis record stands alone as the row.

Next comes the `technician_step` field. In this case the record was folded in with no technician step, so the value is `skipped`, the same value used for a test or a demo. It would be `pending` while the chain waits for the technician, and `confirmed` once the technician returned with a confirmed or corrected cause. The output states the value in one line, and the report shows it beside the cause. "cause proposed, technician step skipped" tells the reader something different from "cause proposed, technician still working".